The Call Handling group of the Zoom Phone API has four endpoints in the granular OAuth scopes reference of the Zoom plugin for Claude (anthropics/knowledge-work-plugins). Their scopes come with `:admin`, shown here, or `:master`:

```
Add a call handling setting      phone:write:call_handling_setting:admin
Update a call handling setting   phone:update:call_handling_setting:admin
Delete a call handling setting   phone:delete:call_handling_setting:admin
Get call handling settings       phone:read:list_call_handling_settings:admin
```

The read endpoint is named "Get" but carries a list-style scope name.